**Do I need a `transport` on every managed MCP server in Claude Desktop? For the built-in ones I've been putting "builtin".**

Drop that value. Claude Desktop v1.40609.0 (2026-08-27) set these rules for `managedMcpServers` entries. Remove `transport: "builtin"`, since a built-in Microsoft 365 or GitHub entry takes no `transport`. An entry that is not a built-in server and has no `transport` needs `transport: "http"`, or `"sse"` or `"stdio"`. Remove the `source` field too.

The old forms were accepted until October 7, 2026, 12:00 PM Pacific Time. After that, a non-conforming entry is rejected and its connector is unavailable until rewritten. The `source` field is handled differently: the desktop ignores it, but a customer-run Apps Gateway refuses it.